Amara teaches an evening coding class at a community center. She wants her adult students to get short explanations from Claude Code as it writes code, but she has no class time for editing settings files, and she doubts that students would remember to switch something on each week.

The Explanatory Output Style plugin from Anthropic asks for neither. Its README states: "Once installed, the plugin activates automatically at the start of every session. No additional configuration is needed." This works because the plugin is built on a SessionStart hook, which injects its teaching instructions into every session as it begins. Each student installs the plugin, and every later session carries the instructions. Amara should tell the class about the README's warning as well: nobody should install the plugin unless they accept the token cost of its additional instructions and output.